A market research app lets analysts launch long agent jobs, such as compiling a competitor overview. Right now the interface shows a spinner until the end, and an analyst who spots a wrong brief can only wait.

The session event stream in Claude Managed Agents (beta, header `managed-agents-2026-04-01`) fits this need. Through it a developer sends events, streams responses, and interrupts or redirects a session while it is running.

Suppose the job uses an outcome, a defined result that a grader checks against a rubric. The app can replace the spinner with `agent.*` events, such as messages and tool use. A text box can send `user.message` events to steer the work in progress. A stop button can send `user.interrupt`, which pauses work on the current outcome and marks the `result` of `span.outcome_evaluation_end` as `interrupted`. The analyst can then start a new outcome.